**SubQuestionQueryEngine import path and constructor? Using it with Claude.**

Import it from `llama_index.core.query_engine` and build it with `from_defaults`, passing your tools as `query_engine_tools`. This is the Python code in the Claude Cookbook recipe dated March 1, 2024:

```python
from llama_index.core.query_engine import SubQuestionQueryEngine

sub_question_query_engine = SubQuestionQueryEngine.from_defaults(
    query_engine_tools=query_engine_tools
)
```

`query_engine_tools` is a list of LlamaIndex `QueryEngineTool` objects, each wrapping a query engine over one document; the recipe has two, named `lyft_10k` and `uber_10k`. No LLM argument appears in the call. Earlier, the recipe assigned Claude Opus 5.5 to `Settings.llm`.